Noor, a game developer, has her editor set to purple, red, and green accents on a dark background. She would like Claude Code to echo that palette while leaving the rest of its dark look alone.

A custom theme that starts from the `dark` preset and overrides three color tokens does it. She saves this as `~/.claude/themes/dracula.json`:

```json
{
  "name": "Dracula",
  "base": "dark",
  "overrides": {
    "claude": "#bd93f9",
    "error": "#ff5555",
    "success": "#50fa7b"
  }
}
```

The `claude` token recolors the prompt accent, `error` recolors error text, and `success` recolors success text. Every other token falls through to the `dark` preset. The theme shows up in `/theme` under the label Dracula, and selecting it stores `custom:dracula` as her theme preference. If this is her first theme file and it isn't listed, she restarts Claude Code once.